Installing the Anthropic SDK by itself doesn't complete the setup for Claude in Amazon Bedrock (`bedrock-mantle`) in Rust, Ruby or PHP. A Rust project enables a feature flag with `cargo add anthropic --features bedrock`, then runs `cargo add tokio --features macros,rt-multi-thread`. A Ruby project runs `bundle add anthropic` and brings in the AWS library with `bundle add aws-sdk-core`. A PHP project gets the SDK and its AWS library in a single command, `composer require anthropic-ai/sdk aws/aws-sdk-php`.